**Q: So when a critique playground is made for one particular document, my understanding is that the text and the feedback both end up inside the HTML file itself. Do I have that right?**

You do. The document-critique template of the playground plugin, in Anthropic's claude-plugins-official repository, gives three steps for pre-populating a critique playground, a self-contained HTML review tool, for a specific document:

1. Read the document content.
2. Analyze it and generate suggestions with specific line references, clear and actionable suggestion text, and category tags (clarity, completeness, performance, accessibility, ux).
3. Embed both the document content and the suggestions array in the HTML.